**`BetaOrganizationInviteActor` (Anthropic beta organization API)**

`BetaOrganizationInviteActor` is a union type defined with the Invites endpoints of Anthropic's beta organization API, meaning that a value of this type takes one of several alternative shapes. The union has five members. Three of them are `BetaOrganizationInviteUserActor`, `BetaOrganizationInviteServiceAccountActor` and `BetaOrganizationInviteAdminAPIKeyActor`, and the definition indicates the remaining two with the words "or 2 more".

```
BetaOrganizationInviteActor = BetaOrganizationInviteUserActor or BetaOrganizationInviteServiceAccountActor or BetaOrganizationInviteAdminAPIKeyActor or 2 more
```